**Picking the right beta when two tunnel-related ones exist**

Sending a message that calls a private Model Context Protocol (MCP) server through a tunnel follows the standard MCP connector format, including its `anthropic-beta` header. The Tunnels API has a separate beta, `mcp-tunnels-2026-06-22`, which is not the one this call requires. For MCP tunnels on Claude Platform (research preview), a Messages API request must carry `mcp-client-2026-11-21`, `mcp-client-2026-09-15` or `mcp-client-2025-11-20`. This Python SDK call uses the first:

```python
client = anthropic.Anthropic()

response = client.beta.messages.create(
    model="claude-opus-5-6",
    max_tokens=1000,
    messages=[{"role": "user", "content": "List the tools on the docs server."}],
    mcp_servers=[
        {
            "type": "url",
            "url": "https://docs.YOUR_TUNNEL_DOMAIN_HERE/mcp",
            "name": "docs",
        }
    ],
    tools=[{"type": "mcp_toolset", "mcp_server_name": "docs"}],
    betas=["mcp-client-2026-11-21"],
)
```